Five parts of the US Code of Federal Regulations (CFR) are named as applicable to clinical studies: "45 CFR Part 46, 21 CFR Part 50, 21 CFR Part 56, 21 CFR Part 312, and/or 21 CFR Part 812". They are cited alongside International Conference on Harmonisation Good Clinical Practice (ICH GCP). The same wording affirms completed Human Subjects Protection and ICH GCP Training for investigators funded by the National Institutes of Health (NIH) and site staff who conduct, manage or oversee NIH-funded clinical trials. This is the first template compliance statement in the clinical-trial-protocol skill of Anthropic's anthropics/healthcare repository.